Half of a login is what a developer at a car-wash membership app ended up with. He typed the mailbox account name into the settings of his self-hosted Claude Managed Agents server, planning to add the secret later, and forgot. The server log now complains.

The setting `mail.username` and the environment variable `CMA_MAIL__PASSWORD` go together, and either one alone produces an error:

* `mail.username is set and the mail password is not`: set `CMA_MAIL__PASSWORD`, or remove `mail.username`.
* `the CMA_MAIL__PASSWORD environment variable is set and mail.username is not`: set `mail.username`, or remove the variable.

His case is the first, so he sets `CMA_MAIL__PASSWORD` to the mailbox password and restarts the server. Both messages also appear in the output of the `check-mail` command.